**A budgeted request, line by line (Python SDK)**

The request below starts an agentic loop, a run of thinking, tool use and output that can span many requests, on Claude Opus 5.6.

```python
client = anthropic.Anthropic()

with client.beta.messages.stream(
    model="claude-opus-5-6",
    max_tokens=128000,
    output_config={
        "effort": "xhigh",
        "task_budget": {"type": "tokens", "total": 200000},
    },
    messages=[
        {"role": "user", "content": "Trace why the nightly build fails and propose a fix."}
    ],
    betas=["task-budgets-2026-03-13"],
) as stream:
    response = stream.get_final_message()
```

**`betas`.** Task budgets are in beta. They work through the Messages API, need a supported model, and require the `task-budgets-2026-03-13` header. Supported models include Claude Opus 5.6, Claude Opus 4.7, Claude Sonnet 5.6 and Claude Haiku 5.5, and the list varies by platform.

**`effort`.** This setting governs how deeply Claude Opus 5.6 reasons about each individual step. It is the depth control.

**`task_budget`.** This object governs breadth: the total amount of work across the loop. It complements `effort` and does not replace it. The 200000 shown here is a sample figure, and it serves as a target for pacing.

**`max_tokens`.** Two considerations shape this value. First, at `xhigh` or `max` effort it should be at least 64k so that the model has room to think and act on each request, and 128000 satisfies that. Second, it supplies the hard limit. A task budget is advisory, so a firm cap on cost or latency comes from pairing it with a reasonable `max_tokens`, which acts as the absolute ceiling on each request and prevents runaway generation.